**Reactive and preventive work in data engineering**

Anthropic's webinar "Claude Code for Data Engineering" distinguishes two kinds of work that data engineers do. One is reactive: responding to something that has already gone wrong. The other is higher-level architecture, which prevents such problems from arising.

The webinar calls the reactive episodes "fire drills" and illustrates them with three situations. In each, the symptom is visible while the cause is hard to find. When a pipeline breaks, it can happen that nobody knows the reason or what is impacted downstream, among the things that depend on that pipeline. When a user reports data staleness, the failure sits upstream, earlier in the flow of data, and locating it takes hours. When a KPI value changes (a KPI is a key performance indicator), the explanation may be buried under 3 simultaneous PRs, or pull requests.

Anthropic's data engineering team responds by handing much of this reactive work to Claude. The reason the webinar gives is that doing so frees engineers "for the higher-level architecture that prevents these issues in the first place." The handoff is described as covering much of the reactive work, which is not a claim that it covers all of it.

One of the webinar's lessons deals directly with pipeline failures. It teaches how to analyze such a failure with Claude acting as the investigator. The same lesson then extends from diagnosis to repair, covering how to orchestrate class-wide remediation through Claude.